After a refactor of prompt-building code, how does a developer confirm that Claude prompt caching survived? Successful responses prove nothing, because requests that miss the cache succeed too and simply cost more. The sole reliable evidence is the token accounting that the Claude API sends back, found in the response's `usage` object. Its `cache_read_input_tokens`, `cache_creation_input_tokens` and `input_tokens` fields should be rechecked following every prompt-assembly change, as a check made at setup says nothing about later edits.